A Claude Code session running in `bypassPermissions` mode skips the usual permission prompts, yet you can still make it check with you before Claude messages a session located elsewhere, such as a cloud session or a Remote Control session on another computer. Claude Code then holds the outgoing `SendMessage` message until you explicitly approve it. The setting that produces this behavior is `isolatePeerMachines`:

```json
{
  "isolatePeerMachines": true
}
```